**Several things write to our memory store: agent sessions, a backend script and an automated workload. Can I see just the changes from one of them?**

Yes. List Memory Versions, a beta Claude API endpoint that returns a memory store's version history, has three optional query parameters that filter by writer:

- `session_id` keeps versions written by the session with that ID.
- `api_key_id` keeps versions written with the API key that has that ID.
- `service_account_id` keeps versions written by the service account with that ID, a `svac_...` value.

To see what one agent session wrote, for instance:

```
GET /v1/memory_stores/{memory_store_id}/memory_versions?session_id=sesn_011CZkZAtmR3yMPDzynEDxu7
```